A beekeeping advice app's developer is about to write a wrapper: if the backup model's quick attempt comes back with a 429 or 529, try again at normal pace. For some configurations, that wrapper already exists.

The app sends fast mode requests (`speed: "fast"`) and uses client-side fallback, where the Claude SDK's refusal fallback middleware retries a refused request on another model. What follows depends on the fallback entry:

- With `speed` left out, the retry goes at `"fast"`. If it gets a 429 or 529 error, the middleware sends it once more without `speed`.
- With `speed` set to `"fast"`, the entry stays fast only and gets no slower resend.

Leaving `speed` out carries its own risk: on a model with no fast mode, the retry returns a 400 error. Setting `speed` to `null` on each entry sends the retry at standard speed from the start.